**`agent_type` in SessionStart hook input**

`agent_type` is a field in the input that Claude Code passes to SessionStart hooks. It was added in version 2.1.2, released on January 9, 2026. The field carries a condition: it is populated if `--agent` is specified. A hook should therefore count on a value only for sessions launched with that flag.

```
agent_type
```